# Questions about session files on an older Docker Compose release

These answers cover self-hosted Claude Managed Agents on Docker Compose after a rollback, which is a return from an upgraded release to the one that ran before it. A session volume is the on-disk storage that holds a session's `/workspace` files.

**Why does an agent on 0.16.x no longer see what it wrote last week?**
Release 0.16.x and the releases before it don't mount session volumes. Files from before the rollback therefore don't appear in `/workspace`.

**Were those files erased?**
No. The volumes remain on disk, and you can copy the files out of them.

**Is it safe to let agents build up new work in `/workspace` on these releases?**
Treat that work as temporary. On 0.16.x or earlier, a new file lasts only until its sandbox stops.

**What will `/workspace` look like after I upgrade again?**
For most sessions, the upgrade brings the files back in the state that they had before the rollback. The exceptions are sessions that were archived, deleted, or lost in a database restore.

**What happens to those exceptions?**
The upgrade deletes their volumes. Copy each one that you care about before you start the upgrade.

**I turned idle cleanup off. Doesn't that prevent the deletion?**
It doesn't. Idle cleanup is the feature that removes the `/workspace` files of sessions that have been idle for a set time, and the upgrade deletes those volumes even when that feature is off.

**Does leaving idle cleanup off have a side effect?**
Yes. Idle sessions keep their files for as long as it is off, so monitor free disk space during that time.